To get citations that can be traced to their origin, a student using Anthropic's claude-for-legal law-student plugin retrieves them through a legal research connector, which causes each one to be tagged with its source. For primary-law search, citation treatment and checking quoted language, the connector is Descrybe. For U.S. court opinions, PACER dockets and verification of citations, the connector is CourtListener.